**An upload was refused while our Inference hooks page showed shadow mode. Should I worry that tool calls are being stopped too?**

Tool calls aren't stopped. In shadow mode, the Inference hooks state where your AI security server returns verdicts but a deny blocks nothing, the server also receives tool call frames if **Validate tool calls** is on, and no tool call is blocked.

Files are the exception. With **Check files** on (file checks are in beta), a few files are still refused in shadow mode, for example when Anthropic can't read your organization's settings. A refused upload can therefore happen in a Claude Enterprise organization even though your server's denies are not being enforced.